Two contractors compare notes after connecting to the same testing service for different clients. One sees a pair of evaluation tools in his agent's list, the other sees a single one, and they ask which should be used. The TestDino plugin's `testdino-audit` skill tells Claude to use whichever audit tools the TestDino MCP server exposes, with a fixed order of preference. The current tools are a split pair, `get_audit_report` and `submit_audit_report`, and Claude is to prefer them if they are available. The legacy tool is `test_audit`, which takes an `action` parameter, and Claude is to use it only if it is the sole audit tool on offer. A third rule closes the list: "Do not invent a tool that is not in the available tool list." Both setups work, so the first contractor's audit uses the pair and the second's uses `test_audit`.